**Add, change and remove all count as an update**

A woodworking-plans generator lets users attach material to an agent run that already exists, modify it and take it off again. The developer labels the three operations by instinct: "create" for attaching, "update" for modifying and "delete" for removing.

Claude Models on Google Cloud (Anthropic managed) maps them differently. The attached items are session resources, and a single IAM permission, `sessions.update`, authorizes all three routes:

```
POST   /v1/sessions/{session_id}/resources
POST   /v1/sessions/{session_id}/resources/{resource_id}
DELETE /v1/sessions/{session_id}/resources/{resource_id}
```

The other two permissions apply to the session as a whole. `sessions.create` authorizes `POST /v1/sessions` and nothing else, and `sessions.delete` authorizes only `DELETE /v1/sessions/{session_id}`. All three permissions come with `roles/claude.user` and `roles/claude.admin`. An identity with `roles/claude.viewer` can read session resources through `sessions.get` but gets HTTP 403 on the routes above.